**Unexplored ground in the report**

The report of a measured latency search on a Claude API workload accounts for unexplored ground however the search ended, a user's stop included. Three kinds of item are listed: levers not tried, configurations (model, effort and thinking settings) not run, and combinations of changes not crossed. Each comes with its expected size and what testing it would cost. The report also has a fixed finding for the case where the baseline, meaning the current setup, turns out to be both results: "no changes recommended".